During quarterly planning, Fatima, a finance lead at a logistics company, needs to know how the sales pipeline converted to revenue, and the numbers live in the company's Snowflake data warehouse.

The Deepline plugin in the Claude marketplace includes a skill named deepline-analytics for questions like hers. Its description says to use it when answering business analytics, RevOps (revenue operations), GTM (go-to-market) metric, pipeline, revenue, funnel, customer or warehouse questions with Deepline. The skill triggers on certain phrases, and 'query Snowflake' is one example the listing gives. With Deepline added to Claude, Fatima's request to query Snowflake about pipeline and revenue matches both the skill's stated purpose and one of its trigger phrases.